**How full is the festival parking field?**

A drone photographs the overflow field at a music festival, where several hundred cars look like specks. Anil wants Claude Opus 5.6 (`claude-opus-5-6`) to report the number of cars and point to the empty spaces, and he plans to feed both straight to the gate signs.

Through the Messages API's vision support, Claude Opus 5.6 can give both answers, but as approximations. Object counts might not be precisely accurate, especially with large numbers of small objects, which describes this photo exactly. Coordinate and localization outputs are approximate too, and should be verified before anyone relies on them.

Anil can show the count to staff as a rough estimate of occupancy. Before a marshal directs drivers to a spot that Claude located, the dashboard overlays the point on the photo so that a person can check it.